**Cowork just fetched a page from a domain that isn't on our allowlist. How did that get through, and can it open any site it likes?**

If it used the web fetch tool, your allowlist wasn't involved. Web fetch in Claude Cowork runs server-side, and your organization's network egress permissions (the network access settings under **Code execution** in **Organization settings > Capabilities**) don't apply to it.

It isn't unrestricted, though. Web fetch is confined to two sources: search results and URLs that the user has shared. So the page most likely came from a link someone provided or from a search result.